"Change Prompt and Repeat" is step 5, the last step of the prompt evaluation workflow for Claude. It begins once a baseline score exists, meaning the first prompt has been run through the eval dataset, Claude and the grader. The developer then modifies the prompt, for example by adding more guidance, and runs the entire process again. Comparing the new score to the baseline shows whether the change improved performance.